The event log says "interrupted," but a config file changed anyway. That puzzles a robotics team that froze its firmware-packaging agent moments earlier. On a self-hosted Claude Managed Agents server, a pause doesn't guarantee that commands end. The sandbox images shipped with the release usually kill a running command immediately, or within about 30 seconds if the worker still responds, but other workers can let it complete.

Queued work is a second gap. While the agent's status is `pausing`, any worker can begin a queued command or file write, including one that the session history marks as interrupted. In both cases the team should stop the sandbox itself and then verify whether the final tool calls took effect, instead of trusting the history.